**Q: How do I move the cache marker each turn without leaving old markers in my saved chat history?**

Store turns without `cache_control` and add it only when building the request. The `ConversationHistory` helper in the Claude Cookbook prompt caching tutorial (August 14, 2024, Anthropic Python SDK) saves each turn as `{"role": ..., "content": [{"type": "text", "text": content}]}`. Its `get_turns()` method walks backward, substitutes a marked copy of the last user turn, and restores the original order:

```python
def get_turns(self):
    result = []
    user_turns_processed = 0
    for turn in reversed(self.turns):
        if turn["role"] == "user" and user_turns_processed < 1:
            result.append({"role": "user", "content": [{
                "type": "text",
                "text": turn["content"][0]["text"],
                "cache_control": {"type": "ephemeral"},
            }]})
            user_turns_processed += 1
        else:
            result.append(turn)
    return list(reversed(result))
```

Pass the returned list as `messages` to `client.messages.create`.